A student in an infrastructure course is writing his first lookup of a running Claude agent setup and wonders which inputs he is required to fill in.

For the `anthropic_beta_deployment` data source in the Anthropic Terraform provider (`anthropics/anthropic`, public beta), the schema lists three arguments, and all three are optional. The data source reads a Claude Managed Agents deployment, meaning an agent bound to its environment, credentials, initial events and optional schedule. The first argument, `deployment_id`, is a String holding the deployment's unique identifier. The second, `find_one_by`, is a nested set of filters such as `agent_id` and `status`. The third, `betas`, is a List of String with extra values for the `anthropic-beta` header. Since he has the identifier on hand, he writes:

```hcl
data "anthropic_beta_deployment" "lab" {
  deployment_id = var.deployment_id
}
```